**I assumed I'd use MultiVI for my CITE-seq data through Claude's scVI-Tools skill, since it has "multi" in the name. Is that right?**

The skill pairs them differently. In the scVI-Tools skill bundle for Claude, a single skill for deep learning-based single-cell analysis, multimodal data integration is covered by two models, each tied to a data type. TotalVI is the model for CITE-seq data, and MultiVI is the model for RNA+ATAC data. For your CITE-seq experiment, that points to TotalVI. MultiVI becomes the relevant one if you later have a dataset that combines RNA with ATAC measurements. The skill supplies a step-by-step workflow, parameter tuning guidance and troubleshooting for each of the two.